# Postmortem: a Claude key committed inside a Python test fixture

**Summary.** A Developer API key, the secret from the Claude Console that authenticates calls to Claude, was pasted as a string literal into a test fixture and pushed to a shared repository. Keys are meant to stay out of source control, and equally out of client-side code and prompts.

**Response.** The engineer who found the commit opened the API keys page of the Claude Console (`platform.claude.com/keys/api-keys`), which offers Disable and Delete for stopping a key. She picked Disable first because Re-enable reverses it. That reversal is blocked while the organization setting **Allow creating new API keys** is turned off, and the setting was on that day. The Admin API, which manages the organization, then showed the key's `status` as `"inactive"`. Re-enabling the key would have changed it to `"active"`.

After a replacement was deployed, she deleted the old key, which is permanent. A colleague noticed it still in List API Keys and suspected the deletion had failed. It had succeeded: deleted keys remain listed with `status: "archived"`.

**Code fix.** The fixture now uses one of the two patterns that the Claude Python SDK supports:

```python
client = Anthropic()  # reads ANTHROPIC_API_KEY
# Or pass a key that you load from a secrets manager:
# client = Anthropic(api_key=key_from_your_secrets_manager)
```

**Follow-up actions.**

1. Move every key into the secrets manager and put rotation on a schedule.
2. Choose an expiration when creating each key, which caps how long a leaked copy stays usable. It can't be changed after creation.
3. Evaluate IP allowlisting, a feature in beta that restricts where a leaked key works.